Quitting Claude Desktop or losing its connection doesn't necessarily stop Claude Code on a Linux or macOS remote machine, where the processes of an SSH session can carry on. There is a cutoff at 30 days without a connection from Desktop, though other events can end the processes earlier. At that cutoff, the process that Claude Code runs under shuts down and terminates all the Claude Code processes beneath it. That parent process is Desktop's helper program, `server`.